# Memo to a new analyst: what you can hand to the sandbox

Welcome to the team. Much of our exploratory work goes through the Claude API's code execution tool, which lets `claude-opus-5-6` run code in a sandboxed container. These notes cover what to send it, how to send it and one limit to plan around.

**Work worth sending.** Reach for it when a question benefits from computation or file handling: parsing an export, analyzing a dataset, drawing a visualization, running an algorithm or simulation, or doing math with large numbers, many steps or tight precision. You get the results back with any charts, calculations or analysis Claude generated.

**Files it can process.** The Python environment handles a range of types uploaded through the Files API, including:

- CSV, JSON, XML and Excel workbooks in both `.xlsx` and `.xls`
- JPEG, PNG, GIF and WebP images
- Text files such as `.txt`, `.md` and `.py`

**Getting a file in.** Three things are needed together. Upload the file, point to it with a `container_upload` content block, and include the tool in the request. In the Python SDK:

```python
from pathlib import Path
import anthropic

client = anthropic.Anthropic()
file_object = client.files.upload(file=Path("data.csv"))

response = client.messages.create(
    model="claude-opus-5-6",
    max_tokens=4096,
    messages=[
        {
            "role": "user",
            "content": [
                {"type": "text", "text": "Find the three largest outliers in this data"},
                {"type": "container_upload", "file_id": file_object.id},
            ],
        }
    ],
    tools=[{"type": "code_execution_20250825", "name": "code_execution"}],
)
```

**The limit.** There is no internet access inside the container. Claude works with the pre-installed libraries and can't fetch a missing package at runtime, so a prompt that tells it to download your favorite library won't work. Describe the result you want and leave the choice among installed libraries to Claude.